Giving every agent its own scoped identity, and enforcing policy at the level of the individual agent and the individual user, is one part of controlling what autonomous agents are allowed to do. Agent Identity, Cloud IAM, and Agent Gateway are the tools used for it in a technical session from Anthropic and Google Cloud. That session is the on-demand webinar "Claude on Google Cloud: Monitoring and Securing Agents at Scale."